# Configuration review: proposed settings for a self-hosted Claude Managed Agents server

A change request proposes these values for a self-hosted Claude Managed Agents server that uses `store.backend: postgres` and doesn't have `AWS_REGION` set.

| Setting | Proposed value |
| --- | --- |
| `files.store.backend` | `s3` |
| `files.store.gcs.bucket` | `agent-files` |
| `limits.max_streams_per_session` | `0` |
| `limits.event_stream_idle_timeout` | `0` |
| `scheduler.sandbox_claim` | `tool_call` |

**The bucket key is for the wrong backend (blocking).** `files.store.gcs.bucket` applies to `gcs` only. With `s3`, the name goes in `files.store.s3.bucket`. The remaining backends have keys of their own too: `azure` uses `files.store.azure.account` and `files.store.azure.container`, and `directory` uses `files.store.directory.path`, which must point to a directory that exists.

**The region is missing (blocking).** `files.store.s3.region` takes its default from `AWS_REGION`. This server lacks that variable, so the setting is required.

**A zero idle timeout is invalid (blocking).** `limits.event_stream_idle_timeout` is the time that a client's event stream may pass without an event before the server closes it, and it must be greater than zero. Keep the default of `10m`, or choose a longer duration.

**Unlimited streams are valid (confirm intent).** For `limits.max_streams_per_session`, `0` does mean no limit. The default lets clients hold `64` event streams on each server for a session and its threads, and answers the next one with a `429` error. The change removes that cap.

**The sandbox timing is valid (note the trade).** `scheduler.sandbox_claim` determines when a worker can start a session's sandbox. Under `tool_call`, that moment is the first tool call that needs the sandbox, and sessions without such a call use none. The default, `immediate`, allows the start at session creation, which gives the first tool call its shortest wait.